Each continue on a Claude API message thread, meaning a later call that sends only new messages, needs the ID of the last response. Threads are therefore timed over complete conversations, either on an eval or through the application's own timing. One step comes before any timing: check the byte size of a second request to confirm that the API accepted `thread`.